**I loaded `ANTHROPIC_AUTH_TOKEN` from `ant`, and I still have an old `ANTHROPIC_API_KEY` exported. Which one gets used?**

The API key. With both `ANTHROPIC_API_KEY` and `ANTHROPIC_AUTH_TOKEN` set, the key wins over the token, so your Claude API calls authenticate with the old key instead of the OAuth token that the Anthropic CLI just gave you. Setting the token more recently doesn't change that order.

Unset the key before you evaluate the `--env` output:

```sh
unset ANTHROPIC_API_KEY
set -a; eval "$(ant auth print-credentials --env)"; set +a
python my_script.py
```

`ant auth print-credentials --env` prints an assignment for `ANTHROPIC_AUTH_TOKEN`, and `set -a` exports it. With the key gone, the SDK in `my_script.py` uses the token from your `ant` profile.